**Q: We need to sort incoming items into categories. Our business rules are tangled and we have very few labeled examples. Is there an Anthropic walkthrough for a situation like ours?**

Yes. "Classification with Claude", one of the Capabilities guides in the Claude Cookbooks (GitHub repository anthropics/claude-cookbooks), addresses classification tasks, and its description singles out scenarios with complex business rules and limited training data. The guide walks through four stages: data preparation, prompt engineering with retrieval-augmented generation (RAG), testing, and evaluation. RAG here means retrieving relevant material and supplying it to Claude in the prompt. To work through the guide, open its directory under `capabilities` and follow the instructions in `guide.ipynb`.